Inheriting a hotel housekeeping scheduler, a developer finds the beta header `mcp-client-2025-04-04` and a `tool_configuration` block nested in each remote server's definition. She wants the smallest update that keeps the same two tools available.

That header belongs to a deprecated version of the MCP connector, the beta Messages API feature for reaching remote Model Context Protocol (MCP) servers. Migrating to `mcp-client-2025-11-20` takes two edits. Change the beta header, then move tool configuration out of the server definition into an MCPToolset object (type `mcp_toolset`) in the `tools` array. The old `allowed_tools: ["tool1", "tool2"]` becomes:

```json
{
  "mcp_servers": [
    {
      "type": "url",
      "url": "https://mcp.example.com/sse",
      "name": "example-mcp",
      "authorization_token": "YOUR_TOKEN"
    }
  ],
  "tools": [
    {
      "type": "mcp_toolset",
      "mcp_server_name": "example-mcp",
      "default_config": {"enabled": false},
      "configs": {
        "tool1": {"enabled": true},
        "tool2": {"enabled": true}
      }
    }
  ]
}
```

A server that had no `tool_configuration` maps to a toolset with neither `default_config` nor `configs`.